**Why editing Claude's reasoning is blocked**

Mei Lin is building a chess-coaching bot on the Claude API. She can read the reasoning that Claude returns ahead of each answer, and she has an idea: rewrite a few sentences of it to steer later turns toward her preferred openings. Inspecting the JSON, she notices an opaque token stored alongside the reasoning text.

Her bot uses extended thinking, where Claude's assistant message holds a thinking block (the reasoning) followed by a text block (the final answer). The token in the thinking block is its signature, a cryptographic token that ensures the thinking text hasn't been modified.

The signature exists to prevent developers from tampering with Claude's reasoning process, because altered reasoning could potentially lead the model in unsafe directions. Mei Lin's rewrite is exactly the kind of change it guards against, so she should leave the thinking text as Claude returned it.